Claude Haiku 5.5 did better as a subagent than as a solo model on Anthropic's internal defect-search benchmark on Claude Managed Agents, though not well enough to catch Claude Sonnet 5.5 alone. By itself it scored a mean F1 of 0.577 for $25 USD per run. Under Claude Opus 5.5, Claude Fable 5.1, or Claude Fable 5.2 as orchestrator, scores landed between 0.677 and 0.716 at $47 to $88 USD. Claude Sonnet 5.5 alone averaged 0.760 for $103 USD, but its runs ranged from 0.669 to 0.788, and the cause is unknown.